The Model Context Protocol (MCP) addresses the cost of connecting Claude to a large service. GitHub illustrates the scale: it has repositories, pull requests, issues, projects, and much more. A complete GitHub integration built without MCP means authoring a very large number of tool schemas and functions, and the developer has to write, test, and maintain all of that code.